To pull a name and a yes-or-no answer out of a sales email in Ruby, declare each field with `required` and a type, such as `String` or `Anthropic::Boolean`. The Claude Ruby SDK turns the class into a JSON schema, transforms it, and parses Claude's reply into a typed object on `parsed_output`. The class must extend `Anthropic::BaseModel` and is passed to `client.messages.create` as `output_config: { format: ContactInfo }`.

```ruby
class ContactInfo < Anthropic::BaseModel
  required :name, String
  required :demo_requested, Anthropic::Boolean
end

client = Anthropic::Client.new
message = client.messages.create(
  model: Anthropic::Model::CLAUDE_OPUS_5_6,
  max_tokens: 1024,
  messages: [{ role: "user", content: "John Smith wants a demo on Tuesday." }],
  output_config: { format: ContactInfo }
)
contact = message.parsed_output
```